**Q: Our fleet runs mixed Claude Desktop versions. Can my bootstrap server tell which release is calling, and which keys that release understands?**

It can do both. A bootstrap server is the endpoint you host to return per-user configuration, and Claude Desktop identifies itself on that request by sending `Claude/<version>` in the `User-Agent` header. On the schema side, every configuration key in both the v1 and v2 bootstrap JSON Schemas carries an `x-availableInVersion` annotation, which names the first Claude Desktop release that reads the key.

Parse the version from the header and compare it with those annotations to vary your response by client version when you need to. One such case is returning earlier key names to devices before 19.28495.0.